Claude learns which browser tabs are open from text that the Claude API writes, using structured data that your application supplies. With the browser use tool, your application is the authority on which tabs exist, while Claude names the one it wants by `tab_id`. The structured data travels in a tool result as a `browser_state` content block. Claude is never given that JSON directly; it receives the API's text rendering of the `tabs` inventory and of any download entries listed under `state_changes`, the field for a call's side effects.